**`POST /v1/code/runners/self-hosted/pools`**

This endpoint creates a Claude Code self-hosted environment (public beta on Team and Enterprise plans). The response carries the environment ID at `.pool.pool_id` and the secret at `.pool_secret`. That secret is a long-lived credential able to register runners into the environment, so capture the response without echoing it, store the secret as a masked CI secret, and print only the ID. `$ADMIN_TOKEN` is an Owner's claude.ai OAuth access token, and `-H @-` needs curl 7.55 or later.

```bash
create=$(curl -fsS -X POST -H @- \
  -H "anthropic-beta: ccr-byoc-2025-07-29" -H "anthropic-version: 2023-06-01" \
  -H "content-type: application/json" \
  -d '{"name":"ci-test-environment"}' \
  https://api.anthropic.com/v1/code/runners/self-hosted/pools \
  <<<"Authorization: Bearer $ADMIN_TOKEN")
ENVIRONMENT_ID=$(jq -er .pool.pool_id <<<"$create")
ENVIRONMENT_SECRET=$(jq -er .pool_secret <<<"$create")
```